**What happens to users' picks when the first listed model changes**

Putting a different model at the top of `inferenceModels` in Claude Desktop on 3P (third-party) overwrites users' saved model picks the next time they open Claude, after which they may choose again. Some picks survive. A same-family change, for instance to a newer Claude Sonnet, leaves picks from other families alone. Folders in Code hold on to the model last chosen in them. Names that differ in more than the model, as with an `eu.` part, can also leave a pick in place. This behavior applies while `alwaysStartWithDefaultModel` (since version 2.110.0) is off.